**Which nf-core pipeline and version fits which goal**

| Goal | Data type | Pipeline | Version |
|---|---|---|---|
| Chromatin accessibility | ATAC-seq | `atacseq` | 2.1.2 |
| Variant calling | WGS/WES | `sarek` | 3.7.1 |
| Gene expression | RNA-seq | `rnaseq` | 3.22.2 |

The type of data in a directory can be detected automatically by running `python scripts/detect_data_type.py /path/to/data`. Whichever pipeline is indicated, Claude is told to get the user's confirmation of the choice before going further. This mapping and rule come from the `nextflow-development` skill in the Bio-Research plugin of anthropics/knowledge-work-plugins.